`NextMessage()` advances the Go SDK's beta tool runner step by step. The tool runner (`BetaToolRunner`) is the Claude API helper that handles the tool use loop automatically, and it offers two other ways to move that loop forward. `All()` is an iterator for processing each message in the conversation. `RunToCompletion()` suits simple one-shot usage: it runs until Claude produces a final response and returns a `*BetaMessage`.